**Q: My agent hands off to Claude Sonnet 5.5 in the middle of a tool loop. I append a system message with its instructions, but it sometimes doesn't follow them. What now?**

Claude Sonnet 5.5 can ignore appended `role: "system"` messages inside a tool loop, so the usual way of delivering per-model instructions is unreliable at that point. For a Claude API route that switches models inside a tool loop, put each model's instructions in the shared top-level `system` prompt and label each set with the model it is meant for. Send that same prompt to both models. Swapping in a different `system` at the handoff is not a good substitute: if one model checks the other's `thinking` blocks, the changed prompt fails the preserved-thinking prefix check, which requires earlier content to be unchanged.